Two moments decide whether your findings on a Safety Case, an investigation request in Enterprise Frontier Safeguards (beta), land as intended. One is Anthropic's first read of a valid answer: edits are possible up to that point, and what it reads then is final. The other is any swap or removal of the workspace's Case bucket or safety data bucket. Doing that while cases are still unanswered or open can leave your answer unread by Anthropic. The object at stake in both situations is the response file.